**What do I give up on data residency by using Claude Models on Google Cloud (Anthropic managed) instead of the first-party Claude API?**

Mainly the workspace-level controls and Managed Agents coverage. On Claude Models on Google Cloud (Anthropic managed):

* **Workspace geo**, which controls where data is stored at rest, can't be configured. Every workspace uses `"us"`, and the **Workspace geo** field doesn't appear in the Claude Console.
* **The workspace's inference geo settings**, the workspace-wide controls over where model inference runs, can't be configured either.
* **API coverage** is the Messages API only. The first-party Claude API also offers data residency for Managed Agents.

What remains is the per-request `inference_geo` parameter on Messages API calls, with the values `"us"` and `"global"`. Model coverage is nearly the same as on the Claude API, with Claude Mythos Preview as the one omission.